"It gets the first few steps done and then someone has to take over," a product manager at a small accounting-software company tells her team about their AI prototype. She has an hour free for one conference recording and wants one that deals with getting a task all the way to the end.

"The expanding toolkit", a session at Code w/ Claude 2026, fits that goal according to its description, which set out three things. The session would walk through capabilities that had moved into the model over the previous year, such as reliable tool use, context management, writing and running code, and computer use. It would show what changed between model generations. It would also demonstrate how those capabilities "compose into agents that finish work instead of just starting it". The third part matches her problem, and the recording is available on claude.com.